**"command not found" for a hook script**

*My Claude Code hook says "command not found" even though the script is right there in my repo. I'm also tired of fighting nested quotes in the command string. Any fix for either?*

For the first problem, reference the script with an absolute path or with `${CLAUDE_PROJECT_DIR}`. For the second, add `"args": []` to the hook. That switches it to exec form, in which Claude Code spawns the script directly without a shell, so shell quoting is avoided entirely. A hook entry with both fixes, an absolute path and exec form, looks like this:

```json
{
  "type": "command",
  "command": "/absolute/path/to/my-hook.sh",
  "args": []
}
```